`recommendation_provisional` is a flag on the claude-for-manufacturing plugin's intake form that marks a bid recommendation scored on what is known while questions to the customer remain open. When it is true, the intake form contract has the `quote-build` skill quote if the estimator says to. The skill also records on the quote which answers were still outstanding, because those are the assumptions the price rests on.

```yaml
recommendation: bid
recommendation_provisional: true
```